Within Claude Platform, Enterprise Data Controls applies to data kept on Anthropic-managed storage, the default arrangement in which Anthropic stores encrypted copies of a workspace's prompts and responses. It offers two settings. The first is a customer-managed key, meaning an encryption key that the organization holds in its own key management service. The second turns off Anthropic Human Review. Either setting can turn on Access Transparency. An organization gets Enterprise Data Controls by accepting the EFS and Enterprise Data Controls terms, where EFS stands for Enterprise Frontier Safeguards, a beta offering.